**My Python streaming handler for Claude only knows about text. What changes when I enable threshold compaction?**

Threshold compaction (beta) summarizes older context at a token trigger and adds a `compaction` block to the stream. Detect that block type on `content_block_start`, and give `compaction_delta` its own branch apart from `text_delta`. The summary is in `delta.content`; guard it with `or ''` in case it is empty.

```python
import anthropic

client = anthropic.Anthropic()
messages = [{"role": "user", "content": "Help me build a website"}]

with client.beta.messages.stream(
    betas=["compact-2026-01-12"],
    model="claude-opus-5-6",
    max_tokens=16000,
    messages=messages,
    context_management={"edits": [{"type": "compact_20260112"}]},
) as stream:
    for event in stream:
        if event.type == "content_block_start":
            if event.content_block.type == "compaction":
                print("Compaction started...")
        elif event.type == "content_block_delta":
            delta = event.delta
            if delta.type == "compaction_delta":
                print(f"Compaction complete: {len(delta.content or '')} chars")
            elif delta.type == "text_delta":
                print(delta.text, end="", flush=True)

    message = stream.get_final_message()
    messages.append({"role": "assistant", "content": message.content})
```

Appending the final message's `content` sends the `compaction` block back on your next request.